Support for mid-conversation system messages, which are system messages sent after a Claude conversation is under way, is generally available on the first-party Claude API, Claude Platform on AWS, Amazon Bedrock, Google Cloud Vertex AI and Microsoft Foundry. The models are Claude Opus 5, 5.6, 5.5 and 4.8; Fable 5, 5.1 and 5.2; Mythos 5, 5.1 and 5.2; Sonnet 5.6 and 5.5; and Haiku 5.5. Claude Sonnet 5 is excluded. Bedrock adds limits: InvokeModel does not take them on ARN-versioned models or older Mythos models, and Converse does not take them on any model.